**`CMA_SERVER__API_KEY` and other keys changed since the backup**

`CMA_SERVER__API_KEY` must hold the new server API key, in the `.env` file of the release that you're starting, before `cma-server` comes up on Docker Compose after a self-hosted Claude Managed Agents restore. This applies if you replaced the key; skip it and the old key works again. Two other key changes need attention. If the encryption key was rotated after the backup, give the server both keys. Any keys that you revoked after the backup must be revoked a second time.